What happens to a tool call when its permission check breaks after a hook has stepped in? Claude Code 2.1.323 gives two answers. For input rewritten by a hook, the user gets a fresh prompt, and the call is refused when there is no one to respond; this covers `PermissionRequest` hooks. For an earlier "allow" followed by an error in the check, that answer is set aside and the decision is made as though the hook had been silent; this covers `PreToolUse` hooks.